The Guardz plugin for Claude, which brings clients' Guardz security data into Claude, provides nine tools. Its marketplace listing names them as follows:

```
guardz_explain_incident
guardz_explain_issue
guardz_find_identities
guardz_find_tenant
guardz_list_devices
guardz_report_missing_capability
guardz_search_incidents
guardz_search_issues
guardz_search_tenants
```

Every name begins with the prefix `guardz_`, followed by a verb: explain, find, list, report or search.